**Q: Planning to use Claude Sonnet 5.6 through InvokeModel on AWS, with lower effort for follow-up questions. Will that work, and how do I enable it?**

Yes, in beta. The InvokeModel API falls under Amazon Bedrock (`bedrock-runtime`), where per-message effort is supported on Claude Sonnet 5.6 along with Claude Fable 5.2, Claude Mythos 5.2, Claude Fable 5.1, Claude Opus 5.6 and Claude Opus 5.5. Enable it in the request body, not with a header:

```json
"anthropic_beta": ["mid-conversation-output-config-2026-07-01"]
```

Then append an effort-only message after everything already sent, leaving the top-level effort unchanged:

```json
{"role": "system", "content": [], "output_config": {"effort": "low"}}
```

Those six models are the whole list for `bedrock-runtime`. Claude Mythos 5.1, Claude Opus 5, Claude Sonnet 5.5 and Claude Haiku 5.5 are not on it.